Reading the values behind a plotted result takes one gesture: pointing to the data. Zooming in gives a nearer view of the same result. A user who has added Claude Science in Claude and opened the chat on a computer can do either in an animation, or in an interactive chart, network, 3D view, or map that Claude produced on request.